Yusuf's terminal shows hyperlinks badly, so he set a variable to false to disable them in Claude Code, and they turned on instead. His shell profile also replaces `which` with a custom function, and he wonders whether Claude's commands pick it up.

Claude Code version 2.1.314 changed both behaviors. This value now turns hyperlinks off instead of on, and so do `no` and `off`:

```
FORCE_HYPERLINK=false
```

The Bash tool's shell now clears any inherited `which` alias or function. It also stops passing exported `which`/`unsetenv` functions to commands. As a result, `which` is the system command or the zsh builtin. Yusuf's custom function is cleared in the Bash tool's shell, so commands run there get the standard `which`.